**Breaking chat projects out per member or per group**

Project totals do not show which members or RBAC groups produced the activity. The Claude API can split each project along either of those two lines, adding the member or group identifier to each row while paging with the usual `next_page` cursor. The control is the `group_by[]` parameter of `GET /v1/organizations/analytics/apps/chat/projects` (Get Chat Project Usage, beta, for Claude Enterprise organizations with a `read:analytics` key). Its limit is 100 entries, and values other than `user_id` or `rbac_group_id` cause a 400.

```
GET /v1/organizations/analytics/apps/chat/projects?group_by[]=rbac_group_id
```